# One click, traced: the HTTP traffic of a pushed sign-in

Follow a single click on a "Sign in with Claude" button in an app that uses a pushed authorization request (PAR). Signing in with Claude is a Beta Service, so endpoints, parameters and behavior can change during the beta.

**Exchange 1: back end to `auth.claude.com`.** The browser takes no part in this call. The back end sends a `POST` to `https://auth.claude.com/v1/oauth/par`, and the JSON body has these fields:

| Field | Content |
|---|---|
| `response_type` | `"code"` |
| `client_id`, `redirect_uri` | The app's own values |
| `scope` | For example, `"openid email"` |
| `state`, `nonce`, `code_challenge` | The values for this sign-in |
| `code_challenge_method` | `"S256"` |
| `client_assertion_type`, `client_assertion` | Client authentication |

A client assertion is a short-lived JSON Web Token (JWT) issued by your identity provider. A public client has none and omits those two fields.

**Exchange 2: the reply.** Success comes back as HTTP 201:

```json
{
  "request_uri": "urn:ietf:params:oauth:request_uri:EXAMPLE",
  "expires_in": 600
}
```

The `request_uri` lasts 600 seconds. If the reply is an error, the trace stops here and the browser is not redirected.

**Exchange 3: back end to browser.** The click is answered with a 302 that points to `https://auth.claude.com/oauth/authorize`. Two query parameters follow the path, `client_id` and `request_uri`, and nothing else does.

Exchange 3 shows what PAR is for. The scope, `state`, `nonce` and code challenge traveled from server to server in Exchange 1, so the browser carries only the client ID and a short-lived `request_uri` on its way to Claude.